`disable-model-invocation` and `user-invocable` are the two `SKILL.md` frontmatter settings that control who can invoke a Claude Code skill. By default, both the user and Claude can, which suits general-purpose skills. The claude-automation-recommender skills reference (claude-code-setup plugin) describes the overrides:

```yaml
disable-model-invocation: true  # Only user can invoke (for side effects)
user-invocable: false           # Only Claude can invoke (for background knowledge)
```

The first is meant for side effects such as deploy or send, and the second for background knowledge.